Until the user has run the regression suite, each reachability gate appears in Claude's report as unverified, since Claude is instructed to run nothing. The user gets a single patch that creates the folder `attack-surface-regression/`, along with a README covering two runs: first on the ungated install, then with the gates applied. That patch is named `regression.patch`, and it is a deliverable of Default Attack Surface Reduction, Stage 1 of the attack-surface-analysis skill in the Claude Security plugin.